A workspace's AWS region on Claude Platform on AWS controls two things: the gateway endpoint that requests are sent to, and the scope of AWS-side resources such as IAM, CloudTrail and billing. The location of model inference isn't one of them. A workspace in `us-west-2` is reached through the `us-west-2` endpoint, yet that alone doesn't keep inference in the US. Pinning a geography takes `inference_geo` on each request (Claude 4.6 and later models) or a workspace default.